**A five-cent mistake when limiting an agent to five dollars**

Writing `"5"` to limit an agent to five dollars would cap it at five cents, because Claude Managed Agents (beta) reads the value as US cents. The correct string is `"500"`. In the Python SDK it goes into the `budget` parameter of `client.beta.sessions.create`, alongside the agent and environment IDs:

```python
client.beta.sessions.create(
    agent=agent.id,
    environment_id=environment.id,
    budget={"type": "limit", "max_list_cost": {"amount": "500", "currency": "USD"}},
)
```